**Q: We're building a live chat feature. Nearly all the messages are easy and people expect instant replies, but once in a while someone asks something tougher. What Claude model suits that pattern?**

Claude Haiku suits it well. As Claude's fastest model, Haiku is ideal for user-facing applications that need real-time interactions. For the occasional harder task, keep extended thinking in reserve: Claude Haiku 4.5 can think through harder problems when you enable extended thinking with a token budget. One caveat affects your design. Haiku 4.5, unlike Claude Opus and Claude Sonnet, won't decide on its own how much reasoning a request needs, so the tougher messages get that thinking only when you enable it.